An internal expense assistant has grown to six functions, and its developer maintains plumbing around every one. The code finds Claude's request in the response, runs the function, rebuilds the message list and calls the Claude API again. He would rather spend that time on the expense logic.

What he wrote by hand is the client tool round trip. For tools that run in the developer's application, Claude returns a `tool_use` block requesting a call, and the application answers in a second request with a `tool_result` block.

The tool runner in the Claude SDK takes over this exchange. The SDK runs the developer's tools and sends their results back to Claude automatically. He still supplies the six expense functions, and the tool runner replaces his own code for passing calls and results back and forth.